Batches, files, skills and Claude Managed Agents resources are workspace resources in Claude Models on Google Cloud (Anthropic managed), and managing them falls under creating and changing workspace resources. Two of the three predefined IAM roles allow that work: `roles/claude.user`, and `roles/claude.admin`, which includes everything `roles/claude.user` allows. The read-only role, `roles/claude.viewer`, can get and list workspace resources but can't manage them.